Identifying the person who just signed in depends on the ID token, and an app built on signing in with Claude (a Beta Service) receives one only under a specific condition: the authorization request has to ask for `openid`. The place to ask is the `scope` parameter. Every sign-in request must carry `scope`, and its value can be a single sign-in scope or several, such as `openid email`. The other sign-in scopes, requested without `openid`, don't produce an ID token.